**How to set limits before speeding up a Claude application**

Write down four choices before timing any change. `/claude-api latency-optimize` asks for the same four as multiple-choice questions, leaving out any that the request or the code already settles.

1. **Pick a cost ceiling per task.** The options are no extra cost, up to double today's cost, or no limit. Read "no extra cost" as a limit on the total per task rather than on each change. A lever that costs money can still fit when it is paired with savings, such as a smaller model or fewer output tokens. The pairing counts only when its measured total is at or below today's cost and quality holds.

2. **Decide how far quality may fall.** Under "no drop", every change that fits is tested, and the only ones kept are those scoring at least as well as today's setup on the project's eval, allowing for normal run-to-run noise. The alternative allows a drop and also keeps faster changes that score lower. If the project has no eval, quality can't be checked, and results are labeled "quality not checked".

3. **Name the metric.** Choose time to last token (TTLT, until the full task finishes) or time to first output (TTFT, until the first text or tool call appears).

4. **Name the requests.** Choose p50 (typical), p90 (slow) or p99 (slowest). Absent any concern about slow outliers, a deadline or a target, take the median and set no numeric target.

When a target can't be met inside these limits, the finding is stated plainly along with what relaxing each limit would buy. Relaxing one remains the user's decision.